**Q: Our devices are managed, so I expected the system account picker. Why does the local Microsoft 365 connector in Claude Desktop on 3P open a browser instead?**

The picker comes from the OS identity broker, which is used only when its requirements are met. The causes differ by platform.

On macOS, one of three things is missing: Company Portal isn't installed, the SSO configuration profile isn't deployed, or the broker redirect URI isn't registered on the local-mode Entra app.

On Windows, either the device isn't Entra-joined or Entra-registered, or the `microsoftAuthBroker` configuration key is set to `disabled`, which always uses the browser.

Re-check the brokered sign-in requirements. If the connector fell back to the browser after a broker failure, restart Claude Desktop once the cause is fixed.